A quality engineer at a circuit board plant finds that a colleague embedded a reference picture directly in the opening message of a Claude Managed Agents deployment. He needs to recover the picture and learn whether it is a PNG or a JPEG.

Both answers are available through the `anthropic_beta_deployments` data source in the Anthropic Terraform provider (a public beta). Embedded images appear under this path:

```
items.initial_events.user_message.content.image.source.base64
```

That block holds two read-only strings. `data` is the Base64-encoded image data, meaning the picture written out as text. `media_type` is the MIME type of the image, the label that identifies its format; the documented examples are "image/png", "image/jpeg", "image/gif" and "image/webp". The engineer decodes `data` to get the picture back and reads `media_type` to settle the format question.